**Which fields come in with each memory command? I keep hitting KeyErrors on rename.**

A likely cause is reading `path`, which `rename` doesn't take. For the Claude API's `memory_20250818` tool, each tool input has a `command` field plus these:

- `view` takes `path`.
- `delete` takes `path`.
- `create` takes `path` and `file_text`.
- `str_replace` takes `path`, `old_str` and `new_str`.
- `insert` takes `path`, `insert_line` and `insert_text`.
- `rename` takes `old_path` and `new_path`.

In the Claude Cookbook's Python handler, the rename branch therefore reads both of its own fields:

```python
if cmd == "rename":
    return self._rename(tool_input["old_path"], tool_input["new_path"])
```